Before asking what a user wants to change in a corporate practice profile, Claude is directed to lay the profile out in groups and summarize each current value in one line. Four groups hold module settings, for M&A, Board & Secretary, Public Company and Entity Management. The remaining groups are Company / who you are, Active modules, Risk posture, People, Workflow and Integrations. This grouped overview is the second step of `/corporate-legal:customize`, a skill in the corporate-legal plugin of Anthropic's GitHub repository anthropics/claude-for-legal.